**Recovering from a wrong turn in Claude Code: an annotated afternoon**

**14:10.** Marco is about to ship a refactor and runs `/diff` in Claude Code to see what changed. The approach turns out to be wrong.

**14:15.** He weighs three commands. `/rewind` rolls both the code and the conversation back to a checkpoint. `/branch` branches the current conversation so that he can try another direction. `/fork` copies the conversation into a new background session. He wants the bad edits undone, so he picks `/rewind`.

**14:40.** Claude Code itself starts misbehaving. Two commands diagnose problems, and they cover different ground: `/doctor` is a setup checkup for installation and configuration issues that can also fix them, whereas `/debug` looks at runtime issues. Marco tries `/doctor` first and `/debug` second.

**14:55.** The behavior looks like a bug, so he reports it with `/feedback`, which attaches session context to the report.

**15:30.** The second attempt at the refactor is finished. Marco runs `/diff` again, then `/security-review` to check the diff for security vulnerabilities before shipping.

**15:50.** A new task arrives. `/clear` gives him a fresh start while project memory stays in place.

**16:45.** A teammate asks about a decision Marco made in a conversation from the day before, and he goes back to that earlier conversation with `/resume`.